`clear_thinking_20251015` and `clear_tool_uses_20250919` are the two server-side strategies of context editing, a beta feature of the Claude API enabled with the header `context-management-2025-06-27`. The first clears thinking blocks from earlier assistant turns, and the second clears old tool results. A single request can use both. When more than one strategy appears in the `context_management.edits` array, `clear_thinking_20251015` must be listed first.

```json
{
  "context_management": {
    "edits": [
      {"type": "clear_thinking_20251015"},
      {"type": "clear_tool_uses_20250919"}
    ]
  }
}
```